Kenji, a developer at a furniture retailer, has been writing product descriptions by hand-feeding Claude. He copies an item's specifications out of the company database, pastes them into claude.ai, waits for a reply, and pastes the text back. After two hundred items he wants his own program to reach Claude without him in the middle.

The interface for him is the Claude Console / API. An API (application programming interface) is the way one piece of software talks to another. The Claude Console / API is its own entry among Claude's five interfaces, distinct from Chat (claude.ai), Claude for iOS, Claude for Android, and Claude Desktop.

That distinction affects his budget. Using the Claude API and Console is paid for separately, and this holds even if Kenji or his employer already has a paid Claude subscription on the Pro, Max, Team, or Enterprise plan.